Thirty days is the look-ahead window for contract expiration dates in the daily brief of Anthropic's legal plugin. Claude pulls those dates from a connected contract lifecycle management (CLM) system, together with newly executed agreements and contracts waiting for review or signature. A connected customer relationship management (CRM) system adds new opportunities flagged for legal review and deals entering stages where legal must be involved. Both checks are set out in the `/brief` skill of anthropics/knowledge-work-plugins and are skipped for a system that is not connected.